The Chariot plugin for Claude, built for nonprofits and their finance teams, lists four tools with donations in their names: `create_donation`, `get_donation`, `delete_donation` and `count_donations`. Its tool list in the Claude marketplace also includes `get_deposit`, `get_invoice`, `create_payment_source` and `get_dafpay_components`. These eight are part of a longer set of tools shown on the listing.